A dental group has two separate Claude organizations, one for its practices and one for a lab it recently acquired. Only the practices' organization accepted Anthropic's HIPAA agreement. Olga, the operations manager, asks whether the lab is included, and whether everything her staff can open falls under the same terms.

The answer to both questions is no. Anthropic's Business Associate Agreement (BAA) covers only the single organization that accepted it, so the practices' acceptance does not extend to the lab's organization.

Within the covered organization, some features are excluded as well. The BAA excludes features such as Claude Console, Cowork in the cloud, and features currently in beta such as Claude in Office, Claude Design, Claude Slides, and Claude Docs. Olga can put these names on the list of uncovered tools that she shares with staff, noting that they are examples and not the complete set of exclusions.